Tomás handles IT for one subsidiary of a hotel group. The group is replacing its company login service, so he plans to open his subsidiary's Claude settings and swap the connection there himself.

Before starting, he should find out whether the group's parent organization is enrolled in Centralized Management. If it is, the individual Claude or Claude Console organization's settings are not the place for this work. Parent Owners and Admins manage identity providers (the services that handle single sign-on, or SSO), SSO certificates, and verified domains at admin.claude.com instead. Tomás would take the change to one of those parent Owners or Admins, who makes it there.

If the parent organization isn't enrolled in Centralized Management and his organization already has SSO configured, the standard procedure for switching identity providers applies, using the "Identity and access" page of each connected Claude or Console organization.